Residents keep asking a homeowners association app which governing document addresses fences, pets or parking. Its developer maintains hand-typed keyword tags for each document and cannot keep up.

Summary indexed documents, an advanced retrieval-augmented generation (RAG) approach, gives Claude two jobs instead. First, it writes a concise summary of every document in the corpus. Second, it ranks how relevant each summary is to the resident's query. The ranking operates on the summaries.

This Python sketch assumes an existing SDK `client`, a `documents` list and a `query` string:

```python
def ask(prompt):
    response = client.messages.create(
        model="claude-opus-5-6",
        max_tokens=16000,
        messages=[{"role": "user", "content": prompt}],
    )
    return next(block.text for block in response.content if block.type == "text")


summaries = [ask(f"Summarize this document concisely:\n{doc}") for doc in documents]
listing = "\n".join(f"{i}: {s}" for i, s in enumerate(summaries))
ranking = ask(f"Rank these summaries by relevance to: {query}\n{listing}")
```

The list comprehension performs the first job, and the last call performs the second.